`session.status_run_started` is the webhook that Anthropic sends to start the five webhook variants of the Claude Managed Agents self-hosted sandbox demos in the claude-quickstarts repository. The developer deploys a handler for it. That handler verifies the webhook, drains the work queue of the self-hosted environment, and starts one sandbox per claimed session. Each of the five variants does this on a different provider's compute.